**Glossary: multi-agent terms in Claude Managed Agents**

**Dynamic workflow.** The Claude Managed Agents feature for jobs that cover hundreds of documents or many sources. The agent runs many agents, and the work proceeds in phases.

**Workflow run.** One execution of a dynamic workflow. It takes place in the background.

**Agent-written workflow.** The agent is the author of the workflow that a run follows. This has a practical consequence for tuning: when a run should cost less, finish sooner or give better results, the first step is to read what the agent wrote, and changes come only after that.

**`workflow_run.*` events.** The family of events through which Managed Agents reports on workflow runs. The asterisk stands for the individual event names that share the `workflow_run.` prefix.

**Roster.** A set of agents configured for multi-agent coordination. A roster can share a `multiagent` configuration of type `multiagent_20261001` with dynamic workflows, so adopting one does not rule out the other.

**Advisor.** A helper that a session can consult in the middle of a turn. It is configured within `multiagent` by an entry of this shape:

```
advisor: {type: "enabled", model}
```

**Consultation thread.** The kind of thread used when the session consults its advisor.

**Plaintext and redacted delivery.** The two forms in which an advisor consultation can be delivered. Either may apply, so plaintext is not the only case to handle.

The terms fall into two groups. Workflow, run and `workflow_run.*` belong to large phased jobs. Advisor, consultation thread and delivery form belong to mid-turn advice.